**`agent_toolset_20260401` configured for research**

`agent_toolset_20260401` is the built-in toolset type passed to `ant beta:agents create`, the `ant` CLI's beta command for creating a Managed Agent. Its `configs` list holds an `enabled` switch for `web_fetch` and another for `web_search`. A research agent needs the web, so both are true. Any agent with no need for the web gets false for both.

```sh
ant beta:agents create \
  --name "Research Agent" \
  --model '{id: claude-opus-5-6}' \
  --tool '{type: agent_toolset_20260401, default_config: {permission_policy: {type: auto}}, configs: [{name: web_fetch, enabled: true}, {name: web_search, enabled: true}]}'
```